Seed documents are the company materials that the `cold-start-interview` skill reads during setup of the employment-legal plugin in Anthropic's claude-for-legal repository. The skill asks for two things: the current version of the employee handbook and a set of recent employment documents. Its script describes this step to the user in these words: "This is the most important part — I want to see how your team actually works, not just what your policies say."